The organization-level toggle for a feature in Claude Enterprise doesn't hand the feature to everyone once custom role permissions are in place. It makes the feature available for role-based assignment, and the custom roles then control who can use it. For settings managed by role-based access control, both the organization setting and the role setting have to be on for a member to get access.